Replicant MCP is an Android MCP server intended for AI-assisted Android development. It appears as a plugin in the Claude marketplace, where it can be added to Claude. Its listing names five jobs that it handles: building APKs, launching emulators, managing devices, automating UI and analyzing logs. An APK is the package file that an Android app is built into, so the server's work runs from producing the app to inspecting its logs.